Aisha automates data entry for a veterinary clinic's scheduling software. She wants one declaration that gives Claude clicking, typing, scrolling and screen capture together, and her helper function currently stamps a name onto every tool that she registers.

The computer toolset in Claude's beta Messages API matches her goal. It is the object `BetaComputerToolset20260801`, and one entry in `tools[]` with `type: "computer_toolset_20260801"` declares the entire computer tool family. Her helper needs an exception, though: the toolset entry carries no `name`. That sets it apart from the single computer tool, such as `computer_20251124`, which requires `name: "computer"`. The relevant part of her JSON request body is short:

```json
{
  "tools": [
    {"type": "computer_toolset_20260801"}
  ]
}
```

Aisha changes the helper so that it skips the `name` field whenever the type is `computer_toolset_20260801`.